**Q: Three quick ones before launch: can I learn a prompt's size without sending it to Claude, use our Priority Tier capacity, and have customers cover their own usage?**

Yes to all three, each through its own feature.

1. **Token counting** counts the tokens in a message before you send it to Claude.
2. **Service tiers** let a request use your organization's Priority Tier capacity.
3. **Linked billing**, a Messages API feature, lets your customers pay for the Claude usage in your product through their own Claude organization.

Token counting and service tiers are Claude Platform features that work across its APIs. Note that with linked billing the payment runs through a Claude organization belonging to the customer.